Network requirements is one of the reference pages for MCP tunnels in Claude Enterprise. It covers three subjects: hostnames, ports, and forward proxy settings. An MCP tunnel lets Claude reach MCP servers through a tunnel stack, which an organization runs on its clusters or hosts. The page is separate from the Configuration reference page, which deals with the tunnel's proxy settings and chart values.